Forty hex digits after `0x` make a valid EVM address, and 62 to 64 make a valid SUI or APTOS address, when wallets are being onboarded into Tres Finance. The first rule, `^0x[0-9a-fA-F]{40}$`, holds for ETHEREUM, BNB, POLYGON, AVALANCHE_*, ARBITRUM, OPTIMISM, BASE, FANTOM, MOONBEAM and other EVM chains; the second is `^0x[0-9a-fA-F]{62,64}$`. Exchange accounts are exempt, since format validation is meant for on-chain wallets alone. Both patterns belong to the `tres-wallets-upload` skill of the TRES Finance plugin for Claude Code.